**Claude Ship availability restrictions**

Claude Ship, the agent set for GitHub pull requests on Team and Enterprise plans, is unavailable in three configurations. Its agents, Code Review, PR Steward, and Claude Approvals, cannot be used by an organization that has Zero Data Retention enabled, has the HIPAA configuration applied, or uses customer-managed encryption keys. Claude Approvals, the agent that checks pull requests against an approval policy, has additional limits on top of these three.